**Q: I'm writing an MCP client. After an `input_required` result comes back, can I resend the request straight away or do I have to do something first?**

It depends on whether the result contains `inputRequests`, the field listing what the server needs, such as an elicitation for the user to answer. Under MCP proposal SEP-2322 (Multi Round-Trip Requests, created 2026-02-03), a client receiving an `InputRequiredResult` with that field MUST construct the requested input before retrying the original request; the answers go in the retry's `inputResponses`. When the field is absent, as happens when a server sheds load, the client MAY retry immediately. In either case, echo any `requestState` value exactly. For rules changed after the proposal became Final, see the current MCP specification.